# When `forkSession()` throws

`forkSession()`, the TypeScript Agent SDK function that copies a session's transcript into a new session, throws under these conditions:

* The `sessionId` argument is not a UUID.
* The session cannot be found, or it has no messages.
* The `upToMessageId` option, which marks the last message to copy, matches no message in the transcript.

```typescript
import { forkSession } from "@anthropic-ai/claude-agent-sdk";

try {
  await forkSession("not-a-uuid");
} catch (error) {
  console.error(error);
}
```